Kenji handles operations for a three-person property investment partnership, and he keeps a written inventory of every add-on the team uses with Claude. He needs the exact list of what the real estate add-on exposes.

The BiggerPockets plugin for Claude provides nine tools:

- `brrrr_calculator`
- `flip_calculator`
- `health_check`
- `mortgage_calculator`
- `rehab_estimator_calculator`
- `rental_calculator`
- `search`
- `seventy_percent_rule_calculator`
- `wholesale_calculator`

Seven of the names end in `_calculator`, lining up with the seven BiggerPockets.com deal calculators the plugin runs: BRRRR, fix-and-flip, mortgage payment, rehab estimate, buy-and-hold rental, the 70% rule, and wholesale. The other two are `search` and `health_check`. Kenji's inventory should also record the access rule: content search is available to all BiggerPockets members, while the deal calculators require BiggerPockets Pro or an active free Pro trial.